**Preparing an account to test a Claude connector's uploads and downloads**

To try out file uploads and downloads on a Claude connector, a developer needs made-up files rather than real ones and a Claude account that can use file transfers, a feature built on an experimental MCP extension. Someone who has no access, or can't tell, sends a request to have file transfers turned on for testing. It states the email address of the account and, for Team or Enterprise organizations, the **Organization ID** shown in **Organization settings > Organization and access**. The request goes to `mcp-review@anthropic.com`.